A travel-itinerary generator on Kubernetes works until the Idira agent on the node restarts. After that, its token-fetching sidecar can't reach the agent. The pod spec mounts the single file `/tmp/swa-agent/public/api.sock` from the host.

The mount target is what to change. In the file-based setup for Idira Secure Workload Access (SWA) with Workload Identity Federation on Claude Platform, the spiffe-helper sidecar fetches a JWT-SVID (the short-lived identity token exchanged for an Anthropic access token) through the SWA Agent's socket.

Use a `hostPath` volume to mount the directory `/tmp/swa-agent/public` at the same path in the sidecar. Mounting the directory instead of the socket file keeps the mount working when the SWA Agent restarts. Because the path inside the sidecar equals the host path, `helper.conf` keeps `agent_address = "/tmp/swa-agent/public/api.sock"`.